Lars likes tidy settings. In Outlook he sees an odd line wrapped in two strange-looking lines among his instructions to Claude, and he is tempted to delete the wrappers and keep the sentence in the middle.

Those wrappers are marker lines. Claude for Outlook puts the draft preferences summary, which it builds from a user's edits to drafts, on one line between two marker lines in the Instructions field. Learning draft preferences is off unless Anthropic turns it on. While it is off, chat requests leave out a summary that is still in that form.

If those lines have been edited, the add-in may not recognize the summary, and it then sends the text with the rest of the Instructions field, which every Outlook chat request includes. To keep the summary out, Lars can leave the lines untouched while learning is off, or delete the summary in Settings.